**Getting into a Cowork session from the browser**

To work in a Claude Cowork session from inside Chrome, a user opens the side panel of Claude in Chrome. Anthropic announced this change under the title "The Claude in Chrome side panel is now a Cowork session." Opening that panel is the step that places the user in Cowork, and what they do there lands in their history.